# How to fetch an organization's effective settings with the Compliance API

The Compliance API has an endpoint that reports the settings currently in force for one organization. These effective settings are the enforced state after all policies are applied. They can differ from what is configured in the admin console, and they do not reflect limits that come from a member's role.

**1. Collect two values.** You need the organization's UUID, which goes in the URL path, and a Compliance API key. The command below reads them from `ORGANIZATION_ID` and `ANTHROPIC_COMPLIANCE_API_KEY`.

**2. Check that the key can reach the organization.** The organization must belong to the key's organization hierarchy. An unknown organization, or one outside that hierarchy, returns 404.

**3. Send a GET request.**

```bash
curl https://api.anthropic.com/v1/compliance/organizations/$ORGANIZATION_ID/settings \
    -H 'anthropic-version: 2026-10-21' \
    -H "Authorization: Bearer $ANTHROPIC_COMPLIANCE_API_KEY"
```

The command carries two headers. `anthropic-version: 2026-10-21` names the API version, and `Authorization` passes the Compliance API key as a bearer token.

**4. Confirm the response.** A 200 response is one JSON object with four fields at its top level:

- `api_keys`, the Compliance API keys configured for the organization hierarchy
- `organization_id`, the organization identifier
- `settings`, the list of settings in force
- `type`, whose value is `"effective_organization_settings"`

Settings that the organization's administrators cannot change are generally left out of `settings`. Settings that report a compliance arrangement with Anthropic are the exception to that rule.